**Q: Am I right that chat, commands and cloud recording each have their own client object in the Zoom Video SDK for Web?**

You are. The Zoom plugin's navigation guide shows each one reached through a getter on `client`, the `VideoClient`. `client.getChatClient()` returns a `ChatClient` with `send(message)`, `sendToUser(userId, message)`, `sendFile(file, receiverId)` and `downloadFile(fileUrl, ...)`. `client.getCommandClient()` returns an object whose type is `CommandChannel`, with `send(text)` and `sendToUser(userId, text)`. `client.getRecordingClient()` returns a `RecordingClient` with `startCloudRecording()`, `stopCloudRecording()`, `pauseCloudRecording()` and `resumeCloudRecording()`. Every one of these methods returns `ExecutedResult`.

```js
client.getChatClient().send(message);
client.getRecordingClient().startCloudRecording();
```